**"Auto mode could not evaluate this action and is blocking it for safety"**

Claude Code shows this message when the classifier, the model that auto mode uses to classify actions, returned an unparseable response:

```text
Auto mode could not evaluate this action and is blocking it for safety — run with --debug for details
```

Retry the action, which usually succeeds on the next attempt. For details, run the following command and repeat the action, then read the debug log:

```bash
claude --debug
```